**Q: When Claude spots a mismatch on a vendor bill using the ap-processor skill from Anthropic's small-business plugin, what is it supposed to tell me?**

The skill has Claude include four things in each exception, which is its term for a problem found while checking a bill: the vendor, the invoice number, both numbers being compared, and the dollar impact. The stated reason is that "Vague exceptions get ignored." Its example for a price above the purchase order (PO) contains all four:

> Ferguson inv 88231, line 2: billed USD 1,240 per unit, PO says USD 1,160. Two units. USD 160 over.

Ferguson is the vendor, 88231 is the invoice number, the two unit prices are the comparison, and USD 160 is the impact.